**Server-side web tools on the Claude API**

The Claude API offers two tools that give Claude access to the web: web search, which looks things up, and web fetch, which retrieves the content of a page. Both are server-side tools, meaning that they run on Anthropic's infrastructure and your application executes nothing. Once the definitions are in the request, Claude takes care of forming queries, fetching pages and processing the results.

Each definition is a versioned `type` and a `name`, placed in the `tools` array:

```json
{
  "tools": [
    { "type": "web_search_20260318", "name": "web_search" },
    { "type": "web_fetch_20260318", "name": "web_fetch" }
  ]
}
```

The date in the type string determines which capabilities the tool has. The most important of these is dynamic filtering. With dynamic filtering, Claude writes code and runs it against the search results, so that the results are filtered before they enter the context window. The gains are better accuracy and more efficient use of tokens.

Two conditions govern whether dynamic filtering applies. The tool version must be `web_search_20260209`, `web_fetch_20260209` or something later, and the model must be Claude 4.6 or later, a group that includes the Fable and Mythos models. The `_20260318` versions shown above satisfy the first condition.

An older search version, `web_search_20250305`, can still be used. It lacks dynamic filtering, so Claude does not run code to trim results ahead of the context window when that version is declared.